**The `analysis`, `tasks` and `response` tags**

`analysis`, `tasks` and `response` are the XML tag names that connect prompts to parsing code in the Claude Cookbook's Python orchestrator-workers recipe. The orchestrator prompt shows the model `<analysis>` and `<tasks>` blocks, and the worker prompt shows a `<response>` block. Each prompt spells out the exact format to return so that parsing is reliable, and the code passes the same names to the regex helper `extract_xml`.

```python
analysis = extract_xml(orchestrator_response, "analysis")
tasks_xml = extract_xml(orchestrator_response, "tasks")
worker_content = extract_xml(worker_response, "response")
```